**Q: My work phone says to update the Claude app to use voice mode. What versions do I need?**

Voice mode on a phone depends on a recent release of the mobile app. Claude for iOS requires iOS 18 or later, and Claude for Android requires Android 8.0 or later. Install the update, then try voice mode again.

Since this is a work phone, check who controls the installation. If your organization manages the Claude app, ask your IT team to update it. Be aware, too, that the error can look different in CarPlay or on a very old version of the app.